**An auction-catalog agent that is busy twice a month**

Consignments reach a small auction house in bursts, and the agent that drafts lot descriptions then has nothing to do for weeks. Its developer dislikes keeping a process alive just to ask an empty queue for jobs.

Self-hosted Claude Managed Agents (beta on the Claude API and Claude Platform on AWS, header `managed-agents-2026-04-01`) offers a webhook-triggered worker for this case. A handler wakes when the `session.status_run_started` event fires and only then starts polling the queue, which removes the idle poller.

Two conditions apply. The handler needs a webhook endpoint that Anthropic can reach, defined in the Claude Console to listen for `session.status_run_started`. It also has to be built on an SDK worker in Python, TypeScript, or Go, because the `ant` CLI worker doesn't support webhook triggering. If the auction house currently runs the CLI worker, the change means moving to an SDK worker.